**Worked example: checking three header cases against SEP-2243**

SEP-2243, "HTTP Header Standardization for Streamable HTTP Transport", is a Final, Standards Track proposal for the Model Context Protocol (MCP), authored by the MCP Transports Working Group and created on 2026-02-04. The verdicts below apply its rules as accepted. Because it is preserved as a historical record, protocol changes made after finalization are found in the current specification and its changelog.

**Case 1: a tool call.**

```http
POST /mcp HTTP/1.1
Content-Type: application/json
Mcp-Session-Id: 1f3a4b5c-6d7e-8f9a-0b1c-2d3e4f5a6b7c
Mcp-Method: tools/call
Mcp-Name: get_weather

{"jsonrpc":"2.0","id":1,"method":"tools/call","params":{"name":"get_weather","arguments":{"location":"Seattle, WA"}}}
```

`Mcp-Method` equals the body's `method`, and `Mcp-Name` equals `params.name`. Both headers that a `tools/call` request needs are present and agree with the JSON-RPC body, so the request passes the header check.

**Case 2: an `initialize` request with no `Mcp-Name`.** The request carries `Content-Type: application/json` and `Mcp-Method: initialize`, and its body has `"method": "initialize"`. Nothing is missing. A request that involves no tool, resource or prompt requires only `Mcp-Method`, so a server has no reason to demand a name header here.

**Case 3: an integer written two ways.** Servers may mark a tool parameter for mirroring into a header of the form `Mcp-Param-{name}`. Suppose an integer parameter shows up as `42.0` on one side and `42` on the other. As strings the values differ, but servers SHOULD compare integer parameter values numerically when checking header against body. Under that comparison the two are equal, and the difference in spelling is not a mismatch.